Stepping away from your phone during a Claude Code Remote Control session affects forwarded dialogs in two ways. Permission prompts and `AskUserQuestion` questions wait for as long as it takes you to reply. Certain others, including the model-choice prompt that follows a safety refusal, time out after five minutes by default, and the session carries on with that dialog's no-action default. To change the time limit or switch it off, set `dialogExpiry`, on Claude Code v2.1.224 or newer.